**Q: I assumed the Ping username is basically the email, so I mapped that for Claude. Any reason not to? And does sAMAccountName work on the PingFederate side?**

Avoid both. In PingOne, `username` is the default login identifier and may differ from the person's email; it can be something like `testuser1`. The recommended source for both SCIM provisioning and SAML/OIDC SSO is PingOne's `email` (Email Address) attribute. In PingFederate backed by LDAP, use the LDAP `mail` attribute. `sAMAccountName` and `uid` may hold an employee ID or a short username, and they sometimes get mapped to email by mistake. The choice matters on Enterprise plans and Console organizations using SCIM, because Claude requires the provisioned email and the SSO-asserted email to match exactly.